The Zoom RTMS handshake runs across two WebSockets, a signaling socket and a media socket, and each message is identified by its `msg_type` number. As the Zoom plugin for Claude documents it, the client connects to signaling and sends a handshake (1), then receives the response (2) and extracts the media server URL from it. Next it connects to the media socket, sends a second handshake (3) and receives the media handshake response (4). Finally it sends Client Ready (7) to the signaling socket.